**Does MCP confine a server to the directories a client lists?**

No. When a Model Context Protocol (MCP) client tells a server which directories and files are relevant, the protocol does nothing to force the server to keep within them. The list informs the server where to focus, and it should not be mistaken for a way of controlling access. These listed locations are called roots, and they belong to the Roots feature, which protocol version `2026-07-28` marks as deprecated.